Deciding which of two published versions of an MCP server is newer depends on how each one is marked and formatted. The "latest" mark is the first consideration listed. After it come semantic versioning comparison when both strings are valid semantic versions, publication timestamps when neither string is, and a preference for the semantic string when only one of the pair qualifies. Together these four form the version comparison rules that the MCP Registry recommends, at SHOULD strength, for aggregators, meaning services that collect its listings. The MCP Registry remains a preview and may still change in breaking ways or reset data.